The social-content-engine skill is one of the skills in Anthropic's Small Business plugin, published in the GitHub repository anthropics/knowledge-work-plugins. It is built around a standing content calendar, meaning a schedule of posts and emails that survives between sessions. The skill's calendar reference, `reference/calendar.md`, says this calendar "is what makes this a content operation rather than a one-off campaign." Its instruction to Claude on how to treat an existing calendar is brief: "Extend it; do not rebuild it."